**Q: Which models can I call on Claude Platform on AWS? Need the exact strings.**

Claude Platform on AWS, the Anthropic-operated platform reached through an AWS account, offers sixteen models across four families. These are the IDs for the `model` parameter:

| Family | Model IDs |
| --- | --- |
| Claude Fable | `claude-fable-5-2`, `claude-fable-5-1`, `claude-fable-5` |
| Claude Opus | `claude-opus-5-6`, `claude-opus-5-5`, `claude-opus-5`, `claude-opus-4-8`, `claude-opus-4-7`, `claude-opus-4-6`, `claude-opus-4-5` |
| Claude Sonnet | `claude-sonnet-5-6`, `claude-sonnet-5-5`, `claude-sonnet-5`, `claude-sonnet-4-6` |
| Claude Haiku | `claude-haiku-5-5`, `claude-haiku-4-5` |

One entry carries a caveat: Claude Opus 4.5 (`claude-opus-4-5`) is deprecated. Every ID in the table is the same string that the first-party Claude API accepts.